**Session idle timeout** in Claude for Government had its default lowered from 24 hours to 12 hours in release 2026.11.24.1. An existing tenant that was on the default kept 24 hours as a saved value, and the Compliance API shows that saved value as a change by Anthropic. The 24 hours stay until an administrator changes the value or selects **Reset to default**, which gives 12 hours since that release.